**What should I actually ask Claude for if I want my saved room photos turned into a renovation plan?**

Make four requests in your prompt. First, ask Claude to identify the style in your saved images. Second, have it explain what defines that style. Third, ask it to find materials you can actually buy. Fourth, request a spreadsheet organized by material category, so that you can compare costs, quality, and which choices are worth investing in.

For a kitchen, that could read: "Analyze my images and identify the style. Break down what defines it. Research materials I can buy for countertops, cabinets, flooring, backsplash, and hardware, and put them in a spreadsheet by category." Upload the images along with the prompt.